**Q: I'm new to Claude Code. I ran `/tui` and got "Cannot switch renderers in this session". Did I break something, and how do I find out why it happened?**

Nothing broke and nothing changed. `/tui` switches renderers by restarting Claude Code's process, and your session has restrictions that Claude Code can't hand over to the new process, so it stopped there.

The cause is printed in the message itself. Read the text in parentheses, which names the restrictions found:

```text
Cannot switch renderers in this session — it has restrictions a restart can't carry over (permission rules set for this session only). Nothing was changed. Running /tui fullscreen in a session started without them switches every later session too.
```

Here the restriction is permission rules that apply to the current session only.